**Q: How should I lay out the folder for a custom Claude skill? I have some scripts, a few logos and a pile of notes.**

The Claude Cookbook recommends one folder per skill, each containing a SKILL.md file, with other pieces added only as the skill needs them:

```
custom_skills/
├── financial_analyzer/
│   ├── SKILL.md
│   ├── scripts/
│   └── tests/
├── brand_guidelines/
│   ├── SKILL.md
│   ├── REFERENCE.md
│   └── assets/
```

Your scripts go in `scripts/` as modular Python or JS files, and unit tests for them belong in `tests/`. Logos and templates go in `assets/`. Notes that amount to additional documentation fit in `REFERENCE.md`. As the two examples show, SKILL.md appears in every skill, while the rest differs from one skill to the next.